**Worked example: following one Security posture attestation through its life**

An attestation on the Security posture page in claude.ai records how an organization stands on a security control. Anthropic stores it as fields (such as the control, value, dates, and attesting account) and a comment (the written answer saved with it). Consider an administrator named Priya, who attests to a control as Accepted risk, with an end date and a comment explaining her reasoning.

*The end date arrives.* Both the fields and Priya's comment remain stored. The result would be identical if the attestation had ended automatically.

*The organization's custom conversation retention period passes.* Nothing is removed from the attestation, because the fields and the comment are both kept through this event.

*Priya leaves and her account is deleted.* The fields survive, but they no longer include her account. Her written answer is kept.

*A colleague, Tomas, attests to the same control as Completed.* Provided the page does not refuse the save, his fields replace the earlier ones. The comment has three possible outcomes: it is kept, replaced, or deleted.

*Tomas later clears the attestation.* Clearing is one of the two events that end storage, the other being deletion along with the organization. If an error occurs during the clear, the comment might stay stored. The same is true of an error during a replacement such as the one Tomas made earlier.

Through all of these steps, the Activity Feed can hold its own record of who attested. That record never contains the comment, and neither the account deletion, the replacement, nor the clear deletes it.